`data` and `next_page` make up the response when a Claude Enterprise organization lists Claude Academy enrollments (members' records in courses) through the Admin API. An empty `data` array means that no enrollments count toward the organization. The example shows an item's fields for a `user_actor` who completed a course.

```json
{
  "data": [
    {
      "type": "academy_enrollment",
      "id": "acen_01HXYZABCDEFGH",
      "actor": {
        "type": "user_actor",
        "user_id": "user_01J3K4L5M6N7P8",
        "email_address": "sam@example.com"
      },
      "course_id": "acco_tk9do23ky8ac",
      "course_title": "Claude Code 101",
      "status": {
        "type": "completed",
        "completed_at": "2026-10-08T18:04:00Z"
      },
      "created_at": "2026-10-03T16:20:00Z",
      "updated_at": "2026-10-08T18:04:10.250000Z",
      "badge_issued_at": "2026-10-08T18:04:10Z"
    }
  ],
  "next_page": null
}
```